**Retryable and non-retryable: two error categories in the Anthropic SDKs**

"Retryable" describes three kinds of Claude API failure: status 429, any status of 500 or higher, and network failures. A 429 caused by a monthly spend cap is the exception and is not retryable. "Non-retryable" describes the other 4xx errors, such as 400 or 404. Every category that the application treats differently needs its own `except`, `catch` or `rescue` clause, since a single broad catch-all discards the per-status information.

```python
try:
    msg = client.messages.create(...)
except anthropic.RateLimitError as e:       # 429
    ...
except anthropic.InternalServerError as e:  # >=500
    ...
except anthropic.APIStatusError as e:       # other non-2xx
    ...
except anthropic.APIConnectionError as e:   # network
    ...
```